The earnings-analysis skill, included in the earnings-reviewer plugin of Anthropic's financial-services repository, has two required dependencies and one optional one. It requires Python with matplotlib, pandas and seaborn for chart generation, and it requires the DOCX skill for report creation. The XLS skill, used for model updates, is optional and is not required for earnings updates.